The **Connectors** area on a Claude plugin's page lists the connectors that the plugin includes. Open the plugin from your plugins list at claude.ai/customize/plugins/yours to see it. A connector can show states such as **Connected**, meaning it's already connected on your account and nothing remains to do, or **Not connected** or **Not added**, meaning you haven't connected it or it isn't on your account yet. You add or connect those from the plugin's page; on Team and Enterprise plans, an Owner adds them for the organization.